# Reading the numbers in Anthropic's Windsurf case study

Windsurf is an AI coding platform whose IDE (Integrated Development Environment) and Cascade coding agent run on Claude. Anthropic's customer case study on the company reports several figures, and each measures something different.

**800,000+ active users and 1,000+ enterprise customers.** These describe the size of Windsurf's customer base as the case study gave it.

**Over 100M tokens per minute.** This is the processing volume that the case study lists among Windsurf's results with Claude.

**10,000 users in two days.** This is a launch figure. Windsurf reached it within two days of launch, and users numbered in the hundreds of thousands by the end of week two. The case study credits that early adoption to the integration of Claude.

**38%.** The figure is an improvement in acceptance, not an acceptance rate. Jeff Wang of Windsurf said: "Understanding the codebase and improving that technology over time led to a 38% improvement in how often developers accept our AI suggestions." The cause he named was Windsurf's work on codebase understanding.

**Nearly half.** This claim also comes from Wang, and it has two limits. It applies to companies that install Windsurf, and it counts new committed code, not all the code that a company holds. In his words: "In companies that install Windsurf, nearly half of all new committed code is written by our AI."

The user counts and token volume are stated by the case study itself, while the 38% figure and the detailed wording of the code share are quotations from a Windsurf employee.